`is_enabled` is a read-only Boolean on the `anthropic_beta_spend_limit` resource in the Anthropic Terraform provider. It is `false` when extra usage is switched off for the organization, which concerns an `organization` limit. In that state the limit's `amount` is kept, and it applies again once extra usage is switched back on. For all other limits, `is_enabled` is always `true`.